Now that her design agency sends all Claude Code traffic through its own proxy, front-end developer Marguerite wants her old personal sign-in off her laptop. Her credential for that LLM gateway is in `ANTHROPIC_API_KEY`, and she approved it last week.

The command for clearing a saved claude.ai login in Claude Code is `/logout`. It has a second effect that applies to her: it also clears an API key's approval, so she must approve the gateway key again afterward. With `ANTHROPIC_API_KEY` and `ANTHROPIC_BASE_URL` set in her shell, Marguerite runs `claude` and approves the key when asked. She finishes with `/status`, where an `API key` line naming `ANTHROPIC_API_KEY` confirms that the gateway credential is active.